Seeing both ends of an MCP connection makes it easier to understand how they communicate, and that is the only reason the Claude Academy chatbot in "Claude with Google Cloud's Vertex AI" implements both. It is not the typical design for real-world projects. A developer normally picks one side: the side that exposes a service's capabilities to AI models, which is the MCP server, or the side that connects to servers other developers built, which is the MCP client.